**Decision guide: chart type, colors and font in the graphing skill**

The graphing skill, shipped in the claude-tag-data-viz plugin of anthropics/claude-tag-plugins, applies when a user asks to chart, graph, plot, or visualize tabular data and wants more polish than matplotlib's raw defaults. It composes charts with a kit of primitives called chartkit and delivers them as PNG, SVG, or self-contained interactive HTML. Three choices come before any code is written.

**Which chart?** The shape, count and meaning of the data decide.

| The data shows | The skill suggests |
|---|---|
| A trend over time | Lines or day bars |
| Ranked categories | Horizontal bars |
| Parts of a whole, with few slices | A pie is possible |
| Correlation | A scatter |

These pairings are not limits. Stacked areas, dual axes, small multiples and annotated thresholds are all just code for Claude to write.

**Which colors?** Claude is told to check the conversation and its memory for design indicators, such as a tailwind config, CSS variables, or brand guidelines. The meaning of the data counts too: red or amber for errors, green for success. The background of the chart's destination goes to `theme(bg=...)`, and brand colors go to `palette(base=...)` or are used directly. The defaults are a fallback for cases where nothing can be inferred.

**Which font?** Inter is the default. Two conditions change it: the user names a typeface, or the destination has a documented brand font. Without one of those, the chart stays in Inter.